**Describing a Claude message request in Rust**

Before a Rust program sends anything to the Claude API, it chooses a model and writes the user's message. With the public beta Anthropic SDK for Rust, the model is expressed as a `Model` value such as `Model::ClaudeOpus5_6`, and user text is wrapped by `MessageParam::user("Hello, Claude")`. The constructor that gathers these pieces into a single request value is `MessageCreateParams::new`:

```rust
MessageCreateParams::new(Model::ClaudeOpus5_6, [MessageParam::user("Hello, Claude")], 1024)
```